PostgreSQL 11 is the oldest version of that database that the gateway supports as of Claude Code 2.1.290. Until then the floor was version 14, so an administrator whose database runs a release between 11 and 14 moved from below the supported minimum to within it. The component that this requirement belongs to is the Claude apps gateway.